**Can I set header injection for one host and body injection for another?**

*Chatty version: my Claude Managed Agents vault credential (environment-variable type) lists two hosts. One wants the key in a header, the other in JSON. I figured `injection_location` nests under each host?*

It doesn't nest under hosts or under `networking`. `injection_location` is an optional sibling of `networking` inside `auth`, shaped `{header: bool, body: bool}`:

```json
"networking": { "type": "limited", "allowed_hosts": ["a.example.com", "b.example.com"] },
"injection_location": { "header": true, "body": true }
```

The two settings are independent. `allowed_hosts` scopes which hosts a substituted request can target, while `injection_location` scopes which parts of the outbound request have the placeholder replaced with the real secret. Whatever you choose applies across all of the credential's allowed hosts, so enabling `body` for the second host enables it for the first as well.